# Decision guide: which upgrade steps apply to your self-hosted Claude Managed Agents deployment?

**Which release do you run?** Look at the name of the archive that you installed from. Anything earlier than 0.20.0 can go straight to 0.20.0, with no stops at the releases in between.

**Does only the third version number change?** Then it is a patch release, which includes no database schema migration. Neither the backup nor the per-release "From" changes are needed, and on Kubernetes the servers may stay up.

**Which "From" lists do you follow otherwise?** The upgrade guide groups required changes under headings such as "From 0.18.0". Begin at the first heading, which covers the newest listed release, and work backward until you have finished the one for your own release. Unless an item says otherwise, make the change before the maintenance window and only in the new release's files. Leave the old files alone, because the old release won't start when given a setting that it doesn't support.

**Is your deployment customized?** Additional steps for customized deployments apply in these cases:

| Platform | Extra steps are needed if you use |
|---|---|
| Kubernetes | The egress gateway, your own sandbox image, the Files API, or a separate database role for migrations |
| Docker Compose | Agent identity or a separate database role for migrations |

**Do you need the changelog?** Yes, for the less common changes. Open `CHANGELOG.md` in the new archive and read the entry for every release later than yours, watching for security fixes that call for replacing keys. For the procedure itself, follow the documentation's upgrade guide in place of the steps in the changelog.